A 40-50% boost in specialized workflow efficiency from QC agents in lab operations is one result reported by a customer of Bluenote's Claude-powered agents. The same customer said that first drafts of critical documents arrive in minutes rather than days, with areas needing human expert review flagged. These claims come from Kenny Speer, Vice President of Bioinformatics Software Engineering at Guardant Health, the precision oncology company that integrated Bluenote's agents across key operations.